Privacy counsel is marking up a vendor's AI clause that differs from her team's position in nearly every line. After a dozen strikes and insertions the markup is barely legible, and she wonders whether starting fresh is acceptable.

The `/vendor-ai-review` skill in Anthropic's `ai-governance-legal` plugin (`anthropics/claude-for-legal` repository) normally has Claude make the smallest edit possible. It allows replacing a whole clause under one condition only: the counterparty's version is so far from the team's position that surgical edits would be harder to read than a fresh draft.

When that happens, the transmittal that accompanies the redline should say so. The skill offers this wording as an example:

> "We've replaced §8.2 rather than marking it up because the changes were extensive. Happy to walk you through the delta."

The note explains the replacement and offers to go through the differences.